Suppose a vault credential fails to refresh on Monday, and a team adds `vault_credential.refresh_failed` to its Claude Managed Agents webhook endpoint on Tuesday. Monday's event never arrives. Anthropic delivers each event only to endpoints that already had its type selected when the event fired, and nothing is sent retroactively to late subscribers. This rule is the subscription scope of webhooks, and it means event types should be chosen ahead of the work that emits them.